Zoho Desk, as a plugin for Claude, handles comments on support tickets with five MCP tools. A comment is created with `createTicketComment`, changed with `updateTicketComment` and removed with `deleteTicketComment`. Retrieval has two tools, `getTicketComments` in the plural and `getTicketComment` in the singular. The plugin is listed in the Claude marketplace for automating Zoho Desk customer support workflows.